**Which admin areas can be delegated in Claude Enterprise**

Administration in a Claude Enterprise organization can be delegated across seven areas: Billing, Analytics, Privacy, Directory, Libraries, User Management, and Identity & Access. An "Engineering Lead" role, for instance, could get view access to Analytics and nothing else on the list. To find the areas, go to Organization settings > Roles, open an existing custom role or click "Add role," and select the tab between Capabilities and Connectors, which is named Permissions.